Claude Mythos Preview System Card is the title under which Claude Mythos Preview is documented in detail. The card is devoted to that model, and its link is https://www.anthropic.com/claude-mythos-preview-system-card. On the Model cards page of the Claude Platform documentation, it has an entry separate from the cards that pair Claude Mythos 5, Claude Mythos 5.1 and Claude Mythos 5.2 with Claude Fable models.